**Q: If agents write the code this quickly, doesn't the whole modernization shrink by the same amount, approvals and all?**

No. Anthropic's forward deployed engineers, writing in September 2026 in "How to prepare for AI-driven code modernization projects," say that modernizations once scoped as multi-year, all-hands efforts can now finish in months or weeks, but the organizational work on either side often stays the same. Their example is a critical banking system, where every change must pass through change management, review and approval because regulators, auditors and the business require it. Those processes were built on the assumption that a human wrote each change and a human would review each diff. Once agents accelerate the writing, the bottleneck moves from producing changes to mobilizing the organization around them.